# Troubleshooting a group that has its own connection

These entries apply to Claude Desktop 3P managed in the Enterprise Admin Console, when a permission policy (a set of settings for one group) gives that group its own inference provider connection.

**A request header has no value for the group.** Clicking **Edit** next to **Inference provider** in a policy copies the organization-wide connection but leaves out the values of request headers. Enter them again in the policy. Limit them to routing and tenant values: the console keeps each header value and sends it on to users' apps, so a secret must never go there.

**An edit on the Connection page didn't reach the group.** This is expected. Once a policy has its own connection, the group uses only that policy's connection and model settings. Later changes on the **Connection** page stay out, apart from changes to **Disabled models**. Make the change in the policy as well.

**The group can still use a model that should be off.** The organization-wide **Disabled models** list does apply to a policy with its own connection, but only where an entry matches the model ID. Go through each model in the policy that should be unavailable and confirm that an entry of the list matches its ID.

**A disabled model can't be restored for the group.** Policies can switch off additional models, but they cannot take an entry out of the organization-wide **Disabled models** list.

**A model or MCP server can't be added in a policy.** A policy may shorten the organization-wide model list and the managed MCP servers list, never extend them. The exception for models is a policy with its own connection, which has a model list of its own.